`messageStream.finalMessage()` supplies the completed turn whose `stop_reason` must be inspected in a streaming loop over the Claude TypeScript SDK's beta tool runner. The inspection is needed because a tool input cut off partway can still satisfy its schema, so validation will not reject it. When the turn contains a `tool_use` block, let the loop go on only for `tool_use` or `pause_turn`, and stop for any other value.

```typescript
const message = await messageStream.finalMessage();
const hasToolUse = message.content.some((b) => b.type === "tool_use");
if (hasToolUse && message.stop_reason !== "tool_use" && message.stop_reason !== "pause_turn") {
  throw new Error(`tool input cut off by ${message.stop_reason}`);
}
```